An engineering manager watches small fixes get agreed in team chat and then sit for days because nobody opens a ticket or writes the patch. Zapier's CTO built a system aimed at that gap, according to Anthropic's case study on Zapier and Claude Enterprise. Someone adds an emoji to a Slack thread, and that triggers Claude to analyze the context of the conversation, generate code, and create a merge request for the team to review. The whole sequence finishes within minutes. More broadly, Zapier's engineering teams adopted Claude Code quickly and use it for work ranging from code generation to automated merge requests.